**To keep things snappy I cranked the polling rate on my Claude ticket router as high as it goes. No downside, right?**

There is one. Polling on a schedule is the pull-based way to integrate Claude ticket routing, and when the pull frequency is too high, your code might make unnecessary calls to the support ticket system. Dropping the rate a long way has its own risk, since a frequency that is too low might make routing overly slow. If neither extreme suits you, consider the push-based approach, in which the ticket system triggers your routing service with a webhook event. That route requires a public endpoint, and whether it's an option depends on your ticketing system's APIs.